A team runs a warehouse inventory bot with services in several languages. Every time someone changes a lookup function, they also edit a separate JSON description of its inputs for Claude, and the two copies keep drifting apart. The Tool Runner, a beta feature of the Claude API SDKs, removes that second copy by generating each tool's schema automatically from code.

What it reads depends on the SDK language:

- In Python, it uses function signatures.
- In TypeScript, it uses Zod schemas.
- In Java, it uses annotated classes.
- In Go, it uses `jsonschema` struct tags.
- In Ruby, it uses `BaseTool` subclasses.

The team's Python service can therefore describe its stock lookup through the function signature, and the Go service can put `jsonschema` tags on its input struct. PHP is outside this list: its `BetaRunnableTool` wraps a run closure around a schema written by hand.